**Non-promptable offerings on cloud platforms and with ZDR**

For a non-promptable offering, one that reliably limits Claude's instructions, output, or both, who must be eligible depends on what you offer and where. With Enterprise Frontier Safeguards (EFS) on a cloud platform, including Claude Platform on AWS, start with the requirements for each kind of offering. With zero data retention (ZDR), which the classification affects on certain models, ask your Anthropic account team how the eligibility check applies.